# Questions and answers: analytics, reports and Claude Tag in the Anthropic C# SDK

**Which usage and cost reports should new C# code call?**
Prefer the reports by dimension. They arrived in version 13.2.0 (2026-10-23), which labeled the older usage and cost reports legacy. Support for message threads shipped in that version too.

**When did analytics get generally available methods?**
That happened in 13.4.0 (2026-11-02), which added generally available methods for analytics, spend limits and role-based access control (RBAC). The release also put `user_profile_id` on External Keys and Workspaces and defined two session error types, `tool_use_limit_reached_error` and `compaction_limit_reached_error`.

**Can reports be split by parent organization?**
Yes. Version 13.7.0 (2026-11-09) added parent organization filtering and grouping to the usage and cost reports.

**Where does Claude Tag show up?**
Its endpoints, which are for Claude Enterprise organizations, came in 13.3.0 (2026-10-23). Claude Tag metrics joined the analytics summaries and users reports in 13.8.0 (2026-11-10), when Slack channel settings also gained `reply_mode`.

**How are a Claude Tag Bundle's instructions set?**
Update Bundle sets them. It was added in 13.9.0 (2026-11-16), and from that release a Bundle also returns its instructions.

**Does the SDK have error codes for oversized cost reports?**
Version 13.15.0 (2026-11-30) added error codes for cost report size limits. Two unrelated codes came with them: `api_key_requester_unconfirmed` in the Admin API and `user_profile_cleared` on workspace updates. A different size-related code, `image_dimensions_too_large`, dates from 13.12.0 (2026-11-20).